**Q: Multi-cloud team. Can someone map out, platform by platform, which retired Claude models are still served?**

Four retired models have exceptions, spread across these platforms:

- **Claude Models on Google Cloud (Google managed):** Claude Opus 4.1, Claude Opus 4 and Claude Sonnet 4
- **Bedrock:** Claude Opus 4.1
- **Amazon Bedrock (bedrock-runtime):** Claude Sonnet 4.5

Claude Opus 4.1 is the only one of the four listed on both clouds. Claude Opus 4 and Claude Sonnet 4 have their exception on the Google managed platform alone, and Claude Sonnet 4.5 has its exception on bedrock-runtime alone. Outside those exceptions the models are retired. Anthropic's model deprecations page gives retirement dates, and the latest models are the recommended default where possible.